An admin notices that a linked Azure subscription sits under the wrong Anthropic organization in the Verification Portal and wants it under another one. Removing the verification access granted during setup wouldn't help, since the subscription would stay linked. The fix is a request to the Anthropic account team or to Anthropic support, who handle moving a linked cloud account between organizations. Had the admin wanted the link gone altogether, the request to unlink would go to the same people.